# Design note: a thread table for Managed Agents sessions

We plan to show one row per session thread, using the `session_thread` objects from the Claude API's beta Managed Agents endpoints. A session thread is an execution thread inside a session. This note maps columns to fields and records what null means in each.

**Hierarchy.** A session contains one primary thread and zero or more children. The row whose `parent_thread_id` is null is the primary thread and goes at the top. Every other row is indented beneath the thread named in that field, which is the thread that spawned it.

**Origin.** A workflow column displays `workflow_run_id`, the identifier of the workflow run that created the thread. Threads created in any other way have `null` there, and the cell stays blank.

**Status badge.** `status` is the current execution status, and the badge needs four states: `"running"`, `"idle"`, `"rescheduling"` and `"terminated"`.

**Archived marker.** None of the four status values says "archived", so the marker reads `archived_at` instead. A date-time tells us when the thread was archived, and null tells us it has not been.

**Timing columns.** These come from `stats`, which stays null until the thread first changes status, so such rows show a dash.

- `active_seconds` totals the time spent actively running and leaves out idle time.
- `duration_seconds` counts from creation and is frozen at the final update once a thread is archived, so archived rows get no ticking clock.
- `startup_seconds` is the time taken to begin running. Children start immediately and report zero, so the column is informative only for the primary thread.